**Worked example: asking `rfq-to-quote` for a full quote**

Suppose an estimator using the Claude for Manufacturing plugin pastes an RFQ (request for quote) whose drawing shows no revision, and writes "take this RFQ all the way to a quote." That phrase is one the `rfq-to-quote` skill is meant for, along with "run the RFQ chain," "quote this end to end," "quote this from the drawing," or naming an inquiry and asking for the full workflow.

At step 4, the missing revision becomes a question in sendable email text, as would any change the customer says is pending. The skill does not send it. The estimator does that at Gate 1, the first of four approval gates; the others confirm the bid/no-bid (Gate 2), confirm the design (Gate 3) and release the quote. The skill is written so that nothing reaches a customer without the estimator releasing it.

Despite the wording of the request, the skill tells Claude to draft no price, lead time or terms in this pass. A quote resting on an open question prices a guess, the skill says, and once it exists it gets sent. The first pass ends with this message:

"Paused after step 5, at Gate 1 and Gate 2 — the questions are drafted for you to send, and the bid/no-bid is provisional until you confirm it. Steps 6 to 11 run when the customer answers, or when you tell me to quote with those questions as exclusions."

Quoting on exclusions is the estimator's own choice at Gate 2, made after seeing the questions.

The pause is then saved. The intake form goes on the Open work page with `open_questions` exactly as sent, `paused_at_step` and `waiting_on` are set, and a line is written to `## Open inquiries`. A later session picks up at `paused_at_step` without restarting the inquiry.